**Where to revoke Bundle access that no API read shows**

Use claude.ai. A Claude Tag Bundle can hold repository access that its write access and read-only lists omit, for example to a disconnected GitHub organization, and emptying both lists with Update Bundle Repositories leaves that access in place. One case can be handled through the Claude Tag API (beta, available only to Claude Enterprise organizations). For repositories that the GitHub App no longer reaches in the GitHub organization `acme`, adding `acme/*` removes the leftover access. The general form of that entry is `owner/*`.